**Rocket: single-prompt website generation on Claude**

Rocket, which operates as Rocket.new, is a small software company in India and a customer of Anthropic's Claude Platform. Its product takes one natural language prompt and returns a website or web application. The result is meant to be finished on arrival: a multi-page site whose forms and navigation already work and whose design decisions have already been made. Users are not expected to iterate their way toward a completed product.

Depth, meaning a complete multi-page experience from that single prompt, was the priority of Rocket's 35 engineers from the start. Early users confirmed the approach was sound, yet they identified a weakness. Vishal Virani, Rocket's CEO and co-founder, described the recurring feedback this way: "our solutioning is good, but the designs look outdated."

One possible remedy was to hand design generation to a different model. Rocket had been built on Claude Sonnet 4 from the beginning, however, and the team found that switching would cost it the code quality and comprehensiveness it had spent months optimizing with Claude. The engineers declined that tradeoff and committed to reaching both depth and design quality by investing further in Claude's capabilities.

Anthropic's case study of Rocket expresses the outcome in money and time. A comparable website project might cost around $20,000 at a traditional agency and take a month to deliver. On Rocket, according to the case study, it can be generated for about $200 in roughly 15 minutes.